**Waiting twenty minutes for a restore drill**

An operations agent on Claude Opus 5.6 verifies database backups by restoring them, which takes about twenty minutes. Its developer sees that the request after each restore no longer benefits from cached context, and considers chopping restores into four-minute pieces.

The cause is the Claude API's prompt cache, which holds prompt content for reuse across requests and lasts 5 minutes by default. Claude Opus 5.6 can be more likely to run long commands or tests, and the cache can expire while one is still going. When commands outlast those 5 minutes, the fix is the 1-hour cache duration, which comfortably spans a twenty-minute restore.

Writing to the 1-hour cache costs more, so the duration should follow the workload. This agent switches to one hour; a sibling agent whose health checks finish in seconds has no such reason to change.